**How long a disabled user's gateway session lasts**

After an identity provider (IdP) disables someone and turns down the next refresh, that person's Claude apps gateway session ends within the session time-to-live, `ttl_hours`. For everyone else signed in from Claude Code, the same mechanism renews the session without any prompt. The mechanism is the refresh token, which the gateway asks for by default through the `offline_access` scope. An IdP that demands explicit consent for offline access needs the OAuth client configured to permit it.